Nine approval prompts make an automated skill slower than manual work, and owners quit running it. A better design lets reading, matching, computing and drafting proceed without asking, and reserves approval for sends and ambiguous judgment calls, as in this prompt:

```
6 chase emails, one per carrier, USD 2,340 in discrepancies, from your address.
Send them?
```

Placing a single gate at the consequential moment is the fix that `gotchas.md`, from the build-agent skill in Anthropic's Small Business plugin, prescribes for the failure it names "gating every step."